Before the yearly budget review, a procurement lead at an energy company needs to clarify a clause in the paperwork her company signed with Anthropic. The company uses Claude via AWS AI Factories, and because the technical staff always talk to AWS when something breaks, she assumes the AWS contacts can explain the contract as well.

That question belongs with Anthropic. Customers who use Claude via AWS AI Factories contact their Anthropic account team about their Anthropic agreement, so she sends her question about the clause to that team. AWS Support and the AWS account team remain the contacts for service issues with Claude on AWS AI Factories, which is why her engineers use them. Her question concerns the agreement itself, so the Anthropic account team is the one to ask.